**Why a plugin scan comparison silently stops matching in Ruby**

A Ruby check that looks for `credential-exposure` in a plugin's content scan result fails without any error after the change shipped on 2026-12-14. The value is now written `credential_exposure`, since version 2.21.0 of the Anthropic Ruby SDK moved these values from hyphenated kebab-case to underscored snake_case. The field involved is `content_scan.reason`, which that version also turned into an enum.